`SSL_CERT_FILE=/etc/cma-server/ca.pem` is the `.env` line that a Docker Compose install of self-hosted Claude Managed Agents needs for a private certificate authority when the variable isn't set yet. Prepare the file first: put `ca.pem` in the folder with `docker-compose.yml` and run `chmod go+r ca.pem`. Uncomment the mount to `/etc/cma-server/ca.pem`, and add it to the `cma-server` service's `volumes:` list too if the service has its own. Then recreate the `cma-server` container. If `.env` sets the variable already, add the certificate to the file it names.